Lucas built a study helper for history students on the Claude API. It retrieves web pages and answers questions from them. Teachers testing it ask where each claim came from, and Lucas sees no citations to the fetched documents in the responses. He wonders whether his parser is dropping them.

The likely cause is a default. In the beta Messages endpoint (`POST /v1/messages`), citations are disabled by default on the web fetch tool `web_fetch_20250910`. A definition that contains only the required fields leaves them off:

```json
{"type": "web_fetch_20250910", "name": "web_fetch"}
```

The tool has an optional `citations` parameter, of type `BetaCitationsConfigParam` or null, which holds the citations configuration for fetched documents. Lucas needs to add that parameter to his web fetch definition and configure citations there.